Generation is the last of Claude's four processing stages for a request sent through Google Cloud's Vertex AI. The contextualized embeddings, which are numeric representations of tokens already adjusted for context, pass through an output layer that yields a probability for each possible next word. Claude does not always take the word with the highest probability. It combines probability with randomness so that responses are more natural and varied.